A cautious infrastructure engineer likes the idea of chatting with Claude about her company's resilience tests, but she is nervous that a casual question might set off a real outage in staging. The Steadybit connector, which links Claude to a Steadybit chaos engineering tenant, handles this through how its tools are labeled. Tools that only read data are annotated as read-only. Starting an experiment, the step that actually injects a fault into a system, is marked destructive. According to the connector's listing, Claude therefore asks before injecting a fault. She can browse targets and read old results through the read-only tools, and when the conversation reaches launching a run, the listing says Claude checks with her first.